Two goals shape the start of a re-forecast: the scenarios should share one starting point, and planning should not stall on a manual roll-forward. Both are met when Claude first resets the forecast to the most recently closed results, giving every case an identical true-up. The phrase that asks Claude for this in a forecasting prompt is "Pull the latest actuals into the driver model."